A solutions architect has to pick one language model family for a product that runs in clients' cloud accounts, and she wants to see how another team narrowed the field.

Caylent, an AWS Premier Tier Services Partner, started from a constraint. It runs Caylent Accelerate, its agentic delivery system, inside customers' own AWS environments through Amazon Bedrock, so models unavailable on Bedrock were excluded from the start. Caylent then tested frontier and fine-tuned open-source models on three criteria: security, enterprise suitability and task performance.

In Caylent's tests, as reported in Anthropic's case study, Claude stood out on instruction-following, code generation across database dialects, and reasoning over the long contexts that migrations produce. The team gave its final reason this way: "In production, inconsistent outputs are expensive, and Claude's reliability was the deciding factor."